Fresh from learning the plugin format, a bootcamp student has a working copy of the example `expense-reports` plugin on GitHub. She'd like something published under her name and considers sending the practice project in as it stands.

There's no reason to submit it. Anthropic's directory is for plugins that other people will use, and `expense-reports` is only a small demonstration of the format, built for a fictional finance product. The directory also refuses a plugin name that another organization has already listed.

What fits her goal is a plugin of her own, with its own name, skills, and connector, built with the same steps: write the manifest, add a skill, test in Claude Code, run `claude plugin validate`, and push to GitHub. The name should be lowercase words joined by hyphens and specific to her product.